**Lesson: two log types, one service name**

Google Cloud's Cloud Audit Logs records API activity for Claude Models on Google Cloud (Anthropic managed), the Anthropic-run Claude API reached through a Google Cloud project. Entries are written in that project under the service `claude.googleapis.com`, and only requests that pass through this service are covered.

Every API route falls into one of two log types.

| Log type | Default state | Routes covered |
|---|---|---|
| Data Access | Off | Most routes, including messages, batches, files, skills, models, and Claude Managed Agents resources such as credential vaults |
| Admin Activity | Always on | Encryption key routes and some other organization-level routes that the IAM permissions page doesn't list |

The defaults have a practical consequence. In a project whose audit settings are untouched, a call to an encryption key route is logged, while a call to the messages route is not. A record of such requests exists only after Data Access logs are turned on for `claude.googleapis.com` in the project's audit log settings. All the Data Access log types should be selected, since different routes use different ones.

The Claude Console is a boundary case. Admin Activity logs show that someone opened it, but later actions can be missed. Changes made there are recorded by turning on the Compliance API and reading its Activity Feed.

Separately from these logs, each successful API response carries a `request-id` header.

**Exercise.** Which log type records a file upload, and is it on in a new project? *Answer: Data Access logs, which are off until enabled.*